**Design Note: Prompt Caching for a Manuscript Editing Tool on the Claude API**

**Context.** The tool lets a writer submit a long chapter and request successive refinements, such as suggestions for the opening and then for the dialogue. Every request to Claude includes the same chapter as its base content.

**Problem.** Without prompt caching, Claude throws away its preprocessing of the input (tokenization, embeddings and context analysis) as soon as it has sent a response. The next refinement request contains the same chapter, so Claude has to redo all of that preprocessing on text it analyzed moments before. A session of ten refinements would process the chapter ten times.

**Decision.** The tool uses prompt caching. On the first request, Claude carries out the normal preprocessing and stores the results in a cache instead of discarding them. The cache works as a lookup table that pairs a message with the work done on it, and Claude reuses that work if it sees the message again. Iterative editing is among the tasks where prompt caching works best, provided that the base content remains constant while specific aspects are refined. The tool therefore keeps the chapter text the same across a session's requests and states each refinement in a new message.

**Open question: cache lifetime.** The default lifetime is 5 minutes. It can optionally be extended to 1 hour, at a higher cache-write price. Writers who request changes in quick succession are served by the default. Writers who read for long stretches between requests may justify the 1-hour lifetime, so the choice depends on the typical gap between requests in a session.